**PDF page numbers when working with Claude**

PDF page numbers, meaning the ones your PDF viewer displays, are the numbers to use when you refer Claude to specific pages of an uploaded PDF. Don't use the page numbers printed on the document itself. If the viewer says you're on page 12 while the page shows a printed 8, ask Claude about page 12.